**`computer_access_enabled`**

`computer_access_enabled` is an update type in the `ClaudeOrganizationSettingsUpdated` activity of Anthropic's Compliance API (`GET /v1/compliance/activities`). It records a change to the "Computer access" setting. That setting decides whether members whose role allows it may let Claude reach the files, apps, and browser on their own computer from scheduled tasks, Claude on the web, or Claude for iOS and Android. A null `current_value` means the saved value was cleared and the organization's default applies again. A null `previous_value` means nothing had been saved, so the default applied.

```json
{
  "type": "computer_access_enabled",
  "current_value": null,
  "previous_value": true
}
```